When a spoken conversation with Claude turns to harder questions, a paid-plan user can move to a more capable model without ending it, using the model picker in voice mode. Opus and Sonnet are offered there alongside Haiku, the quicker model. Until a switch is made, voice mode starts from the person's usual text chat model. This choice of model applies to paid plans only.